Tomasz works on a backend team and spends most of his day in a terminal. When he wants to compare a handful of numbers, he would rather see bars than read down a column, and he wonders whether his coding assistant can draw them without his leaving the command line.

It can. Anthropic's changelog announced on November 20, 2026 that Claude Code can draw charts in the terminal, its command-line interface (CLI). The drawing is done through easel, a new mod that is built into Claude Code. Tomasz starts by asking Claude Code for a chart. The image accompanying the announcement shows such a request answered with blue bars ranking five regions. He needs Claude Code 2.1.330 on macOS or Linux, with a Pro or Max plan or an eligible Team or Enterprise plan.